When Claude's output stops at the token limit during a PHP tool loop, the partial message can be dropped and the turn repeated with twice the budget. With the beta tool runner in the Claude API's PHP SDK, compare `$message->stopReason` to the `MAX_TOKENS` enum value, read the present limit, and leave the loop if it has reached your ceiling. Otherwise pass the new limit to `setMessagesParams()`. Spell the key `maxTokens`, since keys follow the camelCase names that `toolRunner()` uses for its parameters.

```php
use Anthropic\Beta\Messages\BetaStopReason;

foreach ($runner as $message) {
    if ($message->stopReason !== BetaStopReason::MAX_TOKENS->value) continue;
    $current = $runner->getParams()['maxTokens'];
    if ($current >= 8192) break;
    $doubled = min($current * 2, 8192);
    $runner->setMessagesParams(['maxTokens' => $doubled]);
}
```